**Q: `Connection closed by UNKNOWN port 65535` when I test my Docker `ProxyCommand` entry for Claude Desktop. How do I find the real problem?**

Test the container's SSH server setup from the same terminal, using your own machine and container names:

```bash
ssh build.example.com docker exec devbox /usr/sbin/sshd -t
```

If it prints `Missing privilege separation directory: /run/sshd`, create that folder in the container.

If it prints `no hostkeys available` and the container does have host keys, add `-u root` after `exec` in both the test command and the `~/.ssh/config` entry:

```text
Host devbox-container
  User dev
  ProxyCommand ssh build.example.com docker exec -u root -i devbox /usr/sbin/sshd -i
```

Rerun `ssh devbox-container` until it opens a container shell without a prompt, and then enter `devbox-container` in Claude Desktop's **SSH host** field.